The cap is 500 per Claude Managed Agents session, counted after deduplication across every agent in a multiagent session, and attaching only what is needed matters because a larger number makes the sandbox start more slowly. For document tasks, Anthropic supplies prebuilt ones identified as `xlsx`, `docx`, `pptx` and `pdf`. An agent lists them with a `skill_id`, a `type` of `anthropic` or `custom`, and optionally a pinned `version` in place of the default `latest`; a mounted GitHub repository is the other route in. These units of on-demand, filesystem-based expertise are skills, configured in the agent's `skills[]` array.